The `source` argument in a `file` block of the Anthropic Terraform provider's `anthropic_skill` resource is the path of a file on disk to upload to a Claude skill. It is meant for binary or large files, and Terraform state stores only the file's SHA-256. The read-only `source_sha256` attribute, a Map of String, gives that hash as lowercase hex for each file whose content comes from `source`, keyed by the file's `path`.

```terraform
source = "${path.module}/files/template.xlsx"
```